The Verification Portal application for Enterprise Frontier Safeguards (EFS, in beta) can cover three things on Claude Platform. EFS is the first and Enterprise Data Controls is the second. The third is a data retention exemption for Covered Models, which are the models that require data retention. That exemption allows their use under Legacy zero data retention (Legacy ZDR), and the application includes it only for an organization that already has Legacy ZDR.